**First day with Claude Managed Agents. I have a session ID. What's the smallest Python snippet that starts a turn without missing the early events?**

Use the stream-first pattern: open the event stream, send your `user.message` inside the `with` block while the stream is live, then iterate.

```python
with client.beta.sessions.events.stream(session_id=session.id) as stream:
    client.beta.sessions.events.send(
        session_id=session.id,
        events=[{"type": "user.message", "content": [{"type": "text", "text": "Review the auth module"}]}],
    )
    for event in stream:
        ...  # process events
```

The order matters because a stream delivers only the events that occur after it opens. For real use, add reconnection as well: the stream can fail, or end without an error before the turn is over, so keep reopening it until you read the status event that ends the turn.